**Would switching SDK language spare me the manual beta value?**

*Chatty question, sorry. Our PHP script attaches a Google Cloud Storage bucket to workspaces, and a coworker says having to pass a beta string is a PHP quirk that Go or Rust would handle for us. Worth porting?*

Porting wouldn't change anything, because the behavior is shared. The Python, TypeScript, C#, Go, Java, PHP, Ruby, and Rust SDKs all omit the `anthropic-beta` header on workspace requests that set `inference_data_privacy`. Attaching and detaching Enterprise Frontier Safeguards (EFS) customer-owned storage are requests of that kind, so your code must pass `efs-2026-10-01` to the SDK explicitly in any of the eight languages.

The SDKs do send `anthropic-beta: efs-2026-10-01` unprompted on External Storage requests, the calls on Anthropic's record of your bucket. EFS is in beta.